# Design note: monitoring requests that skip Inference hooks inspection

**Goal.** Report when traffic proceeds without a verdict from the organization's Inference hooks endpoint, using the Compliance API feed (`GET /v1/compliance/activities`). The organization's configuration is fail open, meaning that requests are allowed through uninspected on failure. Fail closed would reject them.

**Signal one: individual requests.** An `inference_hooks_request_failed_open` activity marks a request that went ahead because no verdict could be obtained. The report groups these by `reason`, whose values are `"endpoint_error"`, `"endpoint_timeout"`, `"internal_error"` and `"unspecified"`. Uploaded files are separable because their `event` is `"file"`. Prompts and tool calls share one bucket, since a missing `event` can mean either. `request_id`, Anthropic's identifier, matches the value sent to the endpoint when a call was made.

**Signal two: the circuit breaker.** Counting signal one alone understates uninspected traffic, because the feed records no per-request Inference hooks activities while the breaker is tripped. The monitor therefore also alerts on `inference_hooks_circuit_breaker_tripped`. It reads `fail_mode` to see whether requests proceed uninspected (`"fail_open"`) or are rejected (`"fail_closed"`). `trigger_reason` offers nothing to branch on at present, as its only current value is `"webhook_error"`, for repeated failed calls to the endpoint. The optional `surface` (for example `"claude-code"` or `"claude-ai"`) identifies where the tripping request came from.

**Alert wording.** The alert tells administrators that inspection returns without intervention when the endpoint answers Anthropic's test request with a valid allow or deny, no sooner than 3 minutes after the trip, and that they can re-enable it themselves. It also warns that saving the Inference hooks settings after the trip, changed or not, or generating a new signing secret leaves inspection off until an administrator re-enables it.